**Will the "read it back to me" trick work for a PNG chart?**

*I can't filter the Files API by `scope_id` on our older SDK. I heard you can ask a Claude Managed Agents agent to return its outputs in a message. Mine made a markdown summary and an image.*

It will get you the summary but not the image, because this fallback handles text files only. Send a follow-up `user.message` asking the agent to `read` each file under `/mnt/session/outputs/` and return the contents, which stream back as `agent.message` text.

You pay output tokens for that text, so treat it as a stopgap for an older SDK or an endpoint error. For the chart, move to `@anthropic-ai/sdk` >= 0.88.0 or Python `anthropic` >= 0.92.0, list with `scope_id` and `betas: ["managed-agents-2026-04-01"]`, then download the file.